Lena maintains the checkout form of a bicycle shop. An agent sometimes watches a customer's browser to help with an order, and Lena wants the card number box hidden from that view.

The Zoom Cobrowse SDK handles this with data masking, configured through the `piiMask` setting, which hides sensitive fields from agents. The SDK's get-started guide in the Zoom plugin gives this example, with `maskType` set to `'custom_input'`, a list of CSS selectors and an HTML attribute:

```javascript
const settings = {
  piiMask: {
    maskType: 'custom_input',
    maskCssSelectors: '.sensitive-field, #ssn, #credit-card',
    maskHTMLAttributes: 'data-sensitive=true'
  }
};
```

Lena passes the settings to `ZoomCobrowseSDK.init` on the customer page. To confirm the result, she joins a test session as the agent, where masked fields appear as asterisks.